A tutoring app where students talk through ideas with an assistant succeeds only if the conversation feels rich and human-like. For that kind of need, the relevant trait is an engaging style of response. Anthropic's current Claude models (Claude Fable 5.2, Claude Opus 5.6, Claude Sonnet 5.6 and Claude Haiku 5.5) respond in that engaging way, so Claude suits applications built around this kind of interaction.